When the same prompt is needed often in interactive Claude Code sessions, it can be saved in a Markdown file, and Claude will execute the file's prompt each time it is invoked. A security review prompt is one example:

```markdown
Review this code for security vulnerabilities including:

- SQL injection
- XSS attacks
- Authentication bypass
- Insecure data handling
```

A Markdown file holding a prompt like this is what the command-development skill in Anthropic's plugin-dev plugin calls a slash command.